**Which fix does a bloated agent need?**

Priya builds a literature-review agent on the Claude API. After a few hours its context is full, and she can't tell whether to shorten the chat, discard old lookups or save notes somewhere.

A Claude Cookbook notebook on context engineering, published March 20, 2026, covers three primitives for long-running agents, all with first-party API support:

- **Compaction** compresses conversational history into a summary.
- **Tool-result clearing** drops tool output that can be fetched again, while keeping the record that the call happened.
- **The memory tool** persists knowledge across sessions in external storage.

Each one handles a different slice of the context problem. Priya should first find where her agent's context growth comes from. Long dialogue points to compaction, piles of re-readable files point to clearing, and work that continues in later sessions points to memory.